**Q: Command line or Microsoft 365 support for government agencies using Claude: available yet?**

Both were in early access as of September 30, 2026. On that date Anthropic announced that the Claude Code command-line interface (CLI) and Claude for Microsoft 365 were rolling out in early access through the same environment as Claude for Government, its FedRAMP High authorized platform for federal and state agencies, and with the same administrative controls. Claude for Government itself became generally available that day, while these two products were at the early access stage. An agency that wants to join the early access for either Claude Code CLI or Claude for Microsoft 365 does so by contacting Anthropic's public sector team.